**Who does what in a Claude Enterprise project tags rollout? I'm drafting the plan and need to assign the work.**

Three stages make up this beta feature, and they run in order.

1. An organization owner defines the reporting categories, called tag keys, such as `cost_code` and `team`. That happens in claude.ai, on the tags page at https://claude.ai/admin-settings/tags under **Organization settings**.
2. Your organization's own system calls the Admin API to give each claude.ai project its values, for instance `CC-4410` for `cost_code`.
3. A report adds up usage and cost for each value.

In your plan, book time with an owner first, because the integration needs a tag key to exist before it can set a value under it.